A sparse profile that is true beats one produced by forcing a practice into the wrong category. On that reasoning, a user in maritime law, military justice, tribal court, international arbitration, public international law, academic consulting, amicus-only work or a pro bono panel is asked at setup for a free-form account of their work. The practice profile is then drawn from that account, with flags showing which template fields were filled, which were adapted and which were left empty. Claude receives these instructions from the `cold-start-interview` skill in ai-governance-legal, a plugin in Anthropic's claude-for-legal repository.